**When to resend a fallback credit retry unchanged**

A fallback credit token lasts 5 minutes, and within that window one failure is handled by repeating the request with nothing altered, token included. The token is issued on a refusal under the `fallback-credit-2026-07-01` beta, so that a retry on another model isn't charged again for caching the conversation. Applications that call the Claude API through the SDK get the repeat attempt done for them, since the SDK retries status 529. The failure in question is this `overloaded_error`:

```text
fallback_credit_token: redemption temporarily unavailable
```